An Excel Analysis Skill and a Git Commit Helper Skill show what effective Agent Skill descriptions look like. The Excel one is triggered by Excel files, spreadsheets, tabular data or .xlsx files:

```yaml
description: Analyze Excel spreadsheets, create pivot tables, generate charts. Use when analyzing Excel files, spreadsheets, tabular data, or .xlsx files.
```

The Git one is triggered by requests about commit messages or staged changes:

```yaml
description: Generate descriptive commit messages by analyzing git diffs. Use when the user asks for help writing commit messages or reviewing staged changes.
```

Each `description` states what the Skill does before saying when Claude should use it.